For years, Priya's print shop has labeled its supplier orders in one running sequence. She wonders whether orders drafted by an assistant will continue that sequence or begin again with a scheme of their own.

The inventory-planner skill in Anthropic's Small Business plugin covers this in its rules for purchase order (PO) structure. The PO number is one of the standard contents of every order, and the skill tells Claude to follow the owner's existing numbering if they have one. Claude is to ask the owner rather than start a new series.

In practice, if Priya's sequence is known, the drafted PO takes a number that follows it. If Claude does not know how she numbers her orders, the instruction is to ask her about it and not to make up a fresh sequence.